**Behavior to retest after upgrading Go code to Claude API SDK v2**

Two differences between Go SDK v1 and v2 show up when the program runs. The first is a rejected role: a conversion that once carried any role into the message now fails for everything except `user` and `assistant`, with `mcp.ToMessage` returning an `*mcp.UnsupportedValueError`. The second is an unexpected edit to a conversation history. Copying a `MessageParam` no longer isolates it, so an assignment to `duplicate.OfUser.Content` is visible through the original, unlike the v1 assignment to `duplicate.Content`.